**Q: Our repo has tests but sends no coverage to Codacy. I gather the Codacy plugin for Claude Code can set that up, upload included?**

It can, through the setup-coverage skill. According to the Codacy plugin's listing in the Claude marketplace, setup-coverage sets up test coverage reporting in a repository and configures the upload to Codacy. The skill starts by detecting three things: the testing frameworks, the CI/CD pipelines and the coverage gaps. After that detection, it adds the missing pieces needed to generate coverage and upload it. Both halves of your problem, producing the coverage and getting it to Codacy, fall within what the skill is described as doing.